A hardware store chain's site has a project gallery where customers post comments, and also a Claude-powered assistant that answers DIY questions. A developer searching for "moderation" wants working code for the gallery, and separately wants to stop visitors from tricking the assistant into ignoring its instructions.

These are two different topics on Claude Platform. The gallery comments are user-generated content inside the application, which is what content moderation with Claude addresses. An example implementation is available as the content moderation recipe in the Claude Cookbook, at https://platform.claude.com/cookbook/misc-building-moderation-filter.

The assistant problem concerns moderating interactions with Claude itself. Guidance for that appears separately, under the title "Mitigate jailbreaks and prompt injections". The developer should study the Cookbook recipe when building the comment filter and turn to the jailbreak and prompt injection guidance when working on the assistant.